An operations lead asked Claude to chart some company numbers, and the dashboard skill she built went unused. The `skill-creator` skill, in the skill-creator plugin of anthropics/claude-plugins-official, addresses this. It notes, without naming a model version, that Claude currently has a tendency to "undertrigger" skills, meaning not to use them when they'd be useful. To counter this, it advises making descriptions a little bit "pushy".

Its example starts from "How to build a simple fast dashboard to display internal Anthropic data." and adds: "Make sure to use this skill whenever the user mentions dashboards, data visualization, internal metrics, or wants to display any kind of company data, even if they don't explicitly ask for a 'dashboard.'" The operations lead can extend her own `description` field the same way, naming the related topics and requests that should bring the skill in.